**We're choosing an Opus version for a multi-cloud agent that trims its history with a summary plus a verbatim tail. Which versions have platform gaps?**

That technique is keep-tail compaction, in beta on the Messages API with `compact-2026-09-04`. It is offered on the Claude API, Amazon Bedrock, Amazon Bedrock (bedrock-runtime), Claude Platform on AWS, Claude Models on Google Cloud (Google managed), and Microsoft Foundry hosted on Anthropic or on Azure. The Opus gaps are:

| Model | Not listed on |
| --- | --- |
| Claude Opus 5.6 | Plain Amazon Bedrock, Foundry (hosted on Azure) |
| Claude Opus 5.5 | None |
| Claude Opus 5 | None |
| Claude Opus 4.8 | None |
| Claude Opus 4.7 | Foundry (hosted on Azure) |
| Claude Opus 4.6 | Plain Amazon Bedrock, Foundry (hosted on Azure) |

Opus 5.5, Opus 5 and Opus 4.8 therefore cover every one of those platforms.